A crime fiction writing app generates long chapters across several requests. Occasionally a chapter is refused partway through, and the developer's workaround is to discard everything and restart on a different model.

The app already uses Resumable Messages, the beta feature of the Claude Messages API (beta header `resumption-2026-10-08`) that resumes paused turns. It also lets another model take over a refused turn as a fallback. At a refusal, `stop_details.resumption` can have the type `available_on_other_model`, which is distinct from `available` (the turn can be resumed with the token) and from `unavailable`.

When `stop_reason` is `refusal`, the app must not run that response's tool calls. It then reads the resumption type and follows Refusals and fallback with Resumable Messages, the guidance on how another model takes over. The ordinary resume path should still test for exactly `available`, since new types can be added.